# `supports1m` and exact model IDs in Claude Desktop on 3P

`supports1m` on a model entry in Claude Desktop on third-party (3P) works only when the entry's `name` matches the model ID that the model picker uses. A bare alias such as `sonnet` produces no match if discovery returns full model IDs, and the 1M context window entry then doesn't appear. Put `supports1m` on an entry whose `name` is exactly the ID returned by the LLM gateway's `/v1/models` endpoint.